Claims for wheelchair accessories keep coming back denied at a Texas supplier, and the biller suspects a missing modifier. Her reference is a handwritten cheat sheet left by the person who had the job before her.

The CMS Coverage connector in Claude serves medical coders and billers in this position. It finds Medicare billing articles with CPT/HCPCS codes, ICD-10 diagnosis codes, modifiers and documentation requirements, the details needed to submit clean claims and avoid denials. With the connector on, she types, "What modifiers are required for billing wheelchair accessories in Texas?" Other prompts of the same kind include "What are the covered ICD-10 codes for diabetes self-management training?" and "Find the billing article for home oxygen equipment and show me the required HCPCS codes". The connector covers Medicare Part B only, not Part A or Part D.